**Token endpoint reachability for Claude Tag**

The token endpoint is the address on your OAuth 2.0 authorization server where Claude exchanges its identity token for an access token. For a Claude Tag authorization server connection, it must be reachable from the internet over HTTPS and use a domain name, as in `https://auth.example.com/oauth2/token`. The console does not accept an IP address, a private-network name, an Anthropic-owned host, or a cloud token-exchange host.